**Q: Writing help text for a Claude Tag reply mode picker. Which modes need a footnote, and is the value a plain string?**

The value is an object, such as `{"type": "mention_only"}`, and a string returns `400`. The Claude Tag API (beta, Claude Enterprise organizations only) has four `reply_mode` types: `automatic`, `mention_only`, `always_awake` and `thread`. Two have exceptions to footnote.

`mention_only` (**Only when @-mentioned**) has Claude reply when a person @-mentions it. Claude can also reply unmentioned in a thread that it's already part of, and to a person's messages in a code channel, which is one started from another channel.

`thread` (**Start a thread session for every top-level message**) starts a session in a thread under each new top-level message from a workspace member, though some messages don't start one.